"My coding session in the browser can't reach our repository," a developer tells Devika, an Owner of a Claude Enterprise organization that has just applied the unified HIPAA configuration. She is tempted to switch everything back on at once.

The settings involved are network access and the GitHub integration, and both deserve a pause. Each can open an outbound path from Claude Code cloud sessions, such as Claude Code on the web. The Business Associate Agreement (BAA) with Anthropic can cover cloud sessions once an Owner has them on, but it doesn't cover data that leaves through network access or GitHub. Devika should review her organization's own network policy first and turn on only what that policy allows. Both features remain available but not covered, so protected health information (PHI) must stay out of them even after they are on.